# Troubleshooting: MCP clients can't connect, or new tokens are rejected

These entries cover MCP servers that use OAuth authorization over HTTP, under protocol version 2026-07-28.

## The client refuses to proceed after reading the authorization server's metadata

Open the actual metadata document, which must be served through RFC 8414 or OpenID Connect Discovery, and look for `code_challenge_methods_supported`. The value is mandatory. A product may implement PKCE, the code challenge check in the OAuth flow, and still leave the value out. Clients that follow the MCP specification will not connect in that case.

## The server answers `401`

An MCP server validates the token before it handles a request and verifies that the token was issued for it. Invalid and expired tokens receive `401`, so rule out expiry first.

## A fresh token is still rejected

Inspect the audience, which is the `aud` claim in a JWT. The server must reject tokens meant for anyone else, and the `resource` value sent by the client should have become the audience. Products behave in different ways here:

- Some need a setting switched on, or let you define the audience on a scope.
- Others always write their own identifier into the audience. Compare the audience with that identifier in the MCP server.

In the second case, leave the server's URL as `resource` in the Protected Resource Metadata document, which tells clients which authorization servers the MCP server trusts:

```json
{
  "resource": "https://your-server.com/mcp",
  "authorization_servers": ["https://auth.your-server.com"],
  "scopes_supported": ["mcp:tools"]
}
```

That identifier must belong to one MCP server alone, so give each server its own application registration.